An integration that reads plugin settings before changing them needs two scopes on its Enterprise Admin API key: `read:plugins` for the reads and `write:plugins` for the changes. The pairing follows a general rule that read endpoints aren't included in write or delete scopes. Whenever a key must both look up data and modify it, select the read scope too. Only `write:ip_allowlist` departs from this pattern.